**Which Claude Code versions shipped inside the mid-November 2026 Claude Desktop 5.11492 releases? I look after our SSH hosts and I'm updating my records.**

The bundled version changed partway through the series. Claude Desktop v5.11492.0, dated 2026-11-12, bundled Claude Code 2.1.321, and v5.11492.2, dated 2026-11-13, kept that same 2.1.321. Later on 2026-11-13, v5.11492.5 moved to Claude Code 2.1.325.

For administrators of SSH hosts, the SSH helper did not differ between the two 2026-11-13 releases. Both v5.11492.2 and v5.11492.5 listed SSH helper version `87375cc7c944eb9d45c8d9267edc70a4b4827961`. A record that tracks only the helper hash will therefore show one value across those two releases, even though the bundled Claude Code version went from 2.1.321 to 2.1.325.